Two business customers of a logistics assistant built on Claude send the vendor different requests in the same week. A freight carrier wants safety data from its traffic kept in its own cloud account. A warehouse operator wants to be able to withdraw its encryption key on its own decision. The vendor's developer wonders whether either request justifies a separate setup.

Both do. With Enterprise Frontier Safeguards (EFS) on Claude Platform, a platform should use a customer's own bucket and key in two cases: when the customer needs to keep safety data in their cloud account, and when the customer needs to be able to revoke their key. The carrier matches the first case and can hold a bucket in Amazon S3 or Google Cloud Storage, with a key being optional. The warehouse operator matches the second case and holds a key of its own.